A junior associate inherits a client engagement from a colleague and wants to know where the background, the timeline and the loose notes are kept on disk. With the employment-legal plugin from Anthropic's claude-for-legal repository, the matter-workspace skill stores each matter in its own folder, named by the matter's slug (its short identifier):

```
~/.claude/plugins/config/claude-for-legal/employment-legal/matters/<slug>/
├── matter.md
├── history.md
├── notes.md
└── outputs/
```

For background he opens `matter.md`, which holds the client, counterparty, matter type, key facts and overrides. The timeline is `history.md`, a dated log of events, decisions, drafts and reviews. Free-form working notes go in `notes.md`. The `outputs/` subfolder holds skill outputs for that matter; it is optional, so a matter may not have one.